An analyst writing a business case for an AI assistant has been told to include before-and-after numbers from a real investment team. The venture firm Airtree reported three for Claude Cowork, through Partner Jackie Vullinghs in a Q&A with Anthropic. Market and competitor research that would have taken two days could be done in minutes. Board meeting summaries that took 30 minutes to write were done in two minutes. Pre-meeting research that took an hour a day was done in minutes. These are Airtree's own figures for its investment team, at a firm that had connected Cowork to its existing tools and created Skills to automate routine work such as board meeting preparation and board summaries.